`text_editor_20250728` is the one version of the text editor tool that Claude Sonnet 5.6 accepts. Code migrating from Claude Sonnet 4 has to switch to it, give the tool the name `str_replace_based_edit_tool`, and delete any handling of the `undo_edit` command. Where the same code uses code execution, upgrade that tool to `code_execution_20260521` as well.

```json
{ "type": "text_editor_20250728", "name": "str_replace_based_edit_tool" }
```